The first result read from a Claude message batch is not necessarily the answer to the first request submitted. The Message Batches API returns results in any order, so code that matches by index can attach answers to the wrong inputs. Matching is done with the custom ID assigned to each request, which the Anthropic Go SDK exposes as `CustomID` on both the request and the result.

```go
request := anthropic.MessageBatchNewParamsRequest{CustomID: "request-1"} // Params omitted here
// later, on each result: result.CustomID
```